**Which browser side effects can be reported to the Claude Messages API**

Four side effects of a browser toolset call can be reported back in a Claude Messages API tool result: one concerns tabs and three concern file downloads. A new tab that stays open is written as `tab_opened`. A download that begins is `download_started`, one that finishes is `download_completed`, and one that fails or is cancelled is `download_failed`. These strings are the allowed `type` values for items in `state_changes`, an optional array on the `browser_state` block that goes in `tool_result` content.

```json
"state_changes": [
  {"type": "tab_opened", "tab_id": "t2"},
  {"type": "download_failed", "download_id": "d7", "url": "https://example.com/b.zip"}
]
```